An architecture firm's drawing-checker agent could run its tools on a spare rack in the office. The lead developer wants to know what the team would take on and give up before committing.

With Claude Managed Agents (beta), the location of the tools decides who secures the sandbox. Anthropic secures it in a cloud environment. With a self-hosted sandbox the job passes to you, and isolation and hardening are both your responsibility. Environment variable credentials, the vault secrets that sandbox code sees only as placeholders, are not available with self-hosted sandboxes, so a design that depends on them points to the cloud.

Two things stay the same in either case: the compliance coverage of Managed Agents and how long it keeps session history. Cloud is the recommended choice unless the tools must run on infrastructure you control.